**Newbie here. If I register only one middleware on my Anthropic SDK client, there's no "next" one to call. Do I have to send the HTTP request myself?**

You don't. An Anthropic SDK middleware can be written as a function whose parameters include the outgoing request and the next handler. What the next handler is depends on position. When another middleware follows yours, the next handler is that middleware. When yours is the last one, which includes being the only one, the next handler sends the request with the HTTP client. The function therefore looks the same wherever it sits. In Python, the two parameters appear like this:

```python
def logging_middleware(request: APIRequest, call_next: CallNext) -> APIResponse[Any]:
```

Here `call_next` is the next handler, and `call_next(request)` forwards the request to it.